Anthropic's own scanning of open source software had produced 1,596 disclosed vulnerabilities as of May 22, 2026. To Anthropic's knowledge, 97 of those had been patched. The company reported both figures in "Using LLMs to secure source code", published May 27, 2026, and offered the gap between them as some indication that discovering vulnerabilities was no longer the bottleneck, which had moved to verification, triage and patching.